Suppose Claude has sent a protein structure as a `.cif` file and a PDB file is wanted instead. Provided the structure has no more than 35,000 atoms and the user has added Claude Science on a paid plan, the viewer can produce it; Free plan users can view the file in 3D but cannot convert it. With the `.cif` file open on a computer, the path is **Download** followed by **PDB**.